Finding a material with desired properties can start from those properties: work back to candidate structures, check the candidates with first-principles simulations, then screen for the ones that can be synthesized. Mapping the whole sky in ultraviolet can start from several space telescopes, whose observations are merged and calibrated before gaps are filled statistically. Anthropic lists both as uses of Claude, with no model version given, for its Claude Team plan for scientists.